Downside risks, along with their triggers, are what Claude is asked to describe for the bear case of an equity research model. For the bull case, the assumptions described should be optimistic yet still achievable, and the base case is meant to capture the most likely scenario. These three descriptions accompany the assumptions and output tables on the Scenarios tab. They are the scenario rationale required by Step 8 of Task 2 in the initiating-coverage skill, in the equity-research plugin of Anthropic's anthropics/financial-services repository.